**How do I point the Anthropic Python SDK at Google Cloud's US multi-region endpoint for Claude? Do I have to list the US regions myself?**

No list is needed, because the single value `"us"` selects it. Install the package with `pip install -U "anthropic[vertex]"`, then create an `AnthropicVertex` client, the Python client for Claude Models on Google Cloud (Google managed):

```python
from anthropic import AnthropicVertex

client = AnthropicVertex(project_id="MY_PROJECT_ID", region="us")
```

Replace `MY_PROJECT_ID` with your Google Cloud project ID. Requests from this client can go to any region in the United States. For the European Union equivalent, pass `region="eu"`. The client authenticates with Application Default Credentials, which you might need to set up by running `gcloud auth application-default login`.